# On-call handoffs in Claude Cowork: the Engineering plugin

An on-call handoff brief is the written record that one engineer leaves for the next at the end of a shift. Claude Cowork can produce it by gathering what happened during the rotation: the pages that fired, the escalations raised by customer support (CS), and the deploys that reached production. With that summary in hand, the incoming engineer does not begin the shift blind. Claude Academy files the task under Engineering and estimates about 10 minutes for it.

A plugin in Cowork ships with skills, which are invoked with a slash command. The Engineering plugin covers engineering workflows, including standups, code review, architecture decisions, incident response and technical documentation. It can work with the tools a team already has, and it can also run standalone.

Two of its skills sit close to on-call work:

- `/standup` generates a standup update from recent activity.
- `/incident-response` runs an incident response workflow, which means triaging, communicating and writing the postmortem.

For a handoff, the plugin's incident-and-ops skills are a convenient starting point, because they are already structured to summarize a shift from the alert stream. The plugin is not a prerequisite, however. Where an admin manages plugins and Engineering has not been made available yet, an engineer can skip the step of adding it and give Cowork a plain-language handoff prompt, which works without the plugin.